Setting a fixed number of thinking tokens is no longer possible on Claude Sonnet 5.6, on Fable 5, 5.1 and 5.2, or on Opus 4.7, Opus 4.8, Claude Opus 5, Claude Opus 5.5 and Claude Opus 5.6. If a Claude API request to any of them contains `thinking: {type: "enabled", budget_tokens: N}`, the response is a 400 error. Rewrite the parameter as `thinking: {type: "adaptive"}` to request thinking on these models.